On Claude Sonnet 5, adaptive thinking is enabled by default. In this mode the model decides how much to think, and the developer steers the depth through the `effort` parameter. When no level is given, `effort` is `high` on the Claude API and in Claude Code. A level can be picked separately for each workload, so different jobs that use Claude Sonnet 5 do not have to share one setting.